Consider an agent that works on the same codebase again and again, where each run turns up something worth knowing the next time. Claude Fable 5 does especially well when those findings are written down and available for reference on a future run. The developer's part is to supply somewhere for the notes to go, and something as basic as one Markdown file qualifies. Such a location for lessons is called a memory system.